**On my Mac, the Option key is getting captured in the JetBrains terminal while I use Claude Code. How do I get it back?**

Two settings need to change when the Option key is captured unexpectedly:

1. In **Settings → Tools → Claude Code [Beta]**, turn off **Enable using Option+Enter for multi-line prompts**.
2. In **Settings > Tools > Terminal**, clear the **Use Option as Meta key** checkbox.

The Option+Enter setting requires a terminal restart, so restart the terminal after changing it.

**Enable using Option+Enter for multi-line prompts** is one of the general settings of the Claude Code JetBrains plugin. As the name says, it lets you press Option+Enter when writing a prompt that spans several lines. It applies to macOS only, so it isn't relevant on Windows or Linux.